A recruiting platform ships an update that asks already connected customers for one more permission. After the first customer agrees, the ID saved in the platform's customers table no longer matches the one in the response.

The platform uses Linked billing, a beta feature for the Claude API in which a customer's approval creates a connection between their Claude organization and one of your user profiles. The original connection had `billing:attribution`, and the update added `offline_access`.

When a customer approves scopes that differ from the existing connection's, the code exchange ends the earlier connection and its OAuth tokens. It then makes a new connection with a new ID. The saved ID and tokens belong to a connection that has ended.

The platform's callback code has to store both the new connection ID and the new OAuth tokens from that exchange, replacing the earlier values.